**I'm following the AWS setup for Claude apps gateway and honestly have no idea what my VPC or subnet IDs are. How do I look them up?**

The AWS CLI can show you both. Start with `aws ec2 describe-vpcs`, which lists your VPCs, and note the ID of the one you'll deploy into. That value becomes `VPC_ID`. Next, list the subnets in that VPC:

```bash
aws ec2 describe-subnets --filters "Name=vpc-id,Values=<your-vpc-id>" \
  --query 'Subnets[].{ID:SubnetId,AZ:AvailabilityZone,CIDR:CidrBlock}' --output table
```

The table shows each subnet's ID, Availability Zone, and CIDR block. Choose two private subnets whose Availability Zones differ, since the gateway's internal load balancer needs subnets in two zones. Their IDs go into `PRIVATE_SUBNETS`, which the Claude apps gateway walkthrough commands read from your shell.